A graduate student in linguistics generates long sample texts through the Claude API on a tight grant, using the legacy model `claude-haiku-4-5`. When a reply stops at 4096 tokens, he wants to send it back so that Claude finishes it, but he fears paying the output charge twice for the same words.

He won't. Sending the cut-off reply as the final assistant message is called an assistant prefill. According to a Claude Cookbook notebook published May 8, 2024, the 4096 tokens sent back are charged a single time as input tokens and are not double-charged as output tokens. His estimate should also count the original prompt twice, because it is resent and double-charged as input.

The technique is limited to Claude Haiku 4.5. Claude Opus 5.5, Claude Sonnet 5.5, Claude Fable 5.1 and Claude Haiku 5.5 return a 400 for any request that ends with an assistant message.